**`ServiceAccounts.Workspaces.Remove` (Anthropic Go SDK)**

`client.Organization.ServiceAccounts.Workspaces.Remove` in the Anthropic Go SDK calls DELETE /v1/organizations/service_accounts/{service_account_id}/workspaces/{workspace_id}. It returns `*anthropic.OrganizationServiceAccountWorkspaceRemoveResponse` and an error. After the context comes one string, which is the workspace ID and not the service account ID, followed by an `anthropic.OrganizationServiceAccountWorkspaceRemoveParams` body.

```go
client.Organization.ServiceAccounts.Workspaces.Remove(ctx context.Context, workspaceID string, body anthropic.OrganizationServiceAccountWorkspaceRemoveParams) (*anthropic.OrganizationServiceAccountWorkspaceRemoveResponse, error)
```